**Which host does the Proxy Mail QA plugin talk to?**

It connects to api.proxymail.qa. The Proxy Mail QA plugin in the Claude marketplace includes a connector, listed under the name Proxymail Qa, and that connector is the part that connects to api.proxymail.qa. The spelling differs slightly between the two: the plugin is written Proxy Mail QA, while the connector appears as Proxymail Qa. The connector ships in the same plugin as the email-testing skills.